Marta is an engineering manager who is sending two developers to Model Context Protocol (MCP) discussions. Looking at the attendee list, she notices engineers from her company's direct rivals and wonders what rules govern a room where competitors shape a shared standard.

Two layers of antitrust policy answer her question. MCP is organized as Model Context Protocol a Series of LF Projects, LLC, so the LF Projects policies, including their antitrust policy, apply to all participants. That matters because participants often work for competing organizations. The LF Projects policies are published at https://www.lfprojects.org/policies/. The MCP project also has its own Antitrust Policy, which sets out how meetings and standard-setting discussions are conducted. Marta can have her developers read both before they join their first meeting, since the rules bind them as participants.